SEP-986 (created 2025-07-16) does not limit Model Context Protocol (MCP) tool names to lower-kebab-case, although it notes that this convention is common. Many tools and clients use uppercase letters, underscores, dots and slashes for namespacing or clarity, and the proposal accommodates them. Its character set is based on patterns used in major clients such as VS Code and Claude, and it aligns with common conventions in programming and APIs. The current MCP specification, not this historical proposal, is authoritative.